**Can someone spell out exactly when `session.thread_terminated` fires? I'm building a thread status view.**

This Claude Managed Agents webhook (beta) covers child threads only, and fires when one is archived or exhausts its retries. By thread type:

- **Subagent:** finishing its work sends it to `idle`, not `terminated`.
- **Advisor thread:** terminates once its consultation completes.
- **Workflow run thread:** terminates when the server archives it, by the end of the run.
- **Primary thread:** never reported by this event. Its end, including archiving the whole session, surfaces only as `session.status_terminated`.

Your view therefore shouldn't wait for `session.thread_terminated` to mark a subagent done, and it needs `session.status_terminated` to close out the primary thread.